**Isn't an account-standing problem with a thinking block just another route to the same 400 as editing history?**

No, the two cases end differently. On models with preserved thinking, such as Claude Opus 5.5, a thinking block is tied to everything before it: `system`, `tools`, and each earlier message. Changing any of these makes the block fail the prefix check, and the request can get a 400 error. `prefix_mismatch_behavior` chooses between that error and dropping the failing blocks.

The standing case doesn't fail the request. When the other account that produced a block is no longer in good standing, the API can drop the block, and the model answers without its reasoning.